A freelance web developer has started using an AI coding assistant in her terminal and notices two dials that both seem to promise better results. She wants one explanation of how they differ before she touches either. Lydia Hallie's article "Choosing a Claude model and effort level in Claude Code," published on claude.com on July 7, 2026, covers this question. It describes the two Claude Code settings that appear to "make the answer better": the model setting and the effort level. The model setting picks the set of fixed weights that handles a request, meaning the model's overall capability range. The effort level controls how much work Claude does on the request. The article explains how each setting works and when to change one rather than the other.